In transaction mode, PgBouncer has no version that safely serves both sides of an upgrade to self-hosted Claude Managed Agents 0.20.0. Release 0.20.0 needs PgBouncer 1.26 or later, or agents' sessions can end permanently, and the old release can stall behind 1.26 or later. This covers Azure's built-in PgBouncer too. Before upgrading, leave transaction mode by switching to a direct database connection or to PgBouncer's session mode. Requests can fail during the switch, so do it at a quiet time.